How many organizations must your integration with Claude's Compliance API reach? Settle that first, because the answer decides where the credential is made and access is fixed once it exists. If every organization beneath a Claude Enterprise parent is needed, go to admin.claude.com and, under Centralized Management, create a parent-organization Compliance Access Key. If just one is needed, claude.ai's API settings page issues a single-organization key limited to it.